Tomás, a backend developer, tries to post a second message to a session on his team's own runners. He puts both the environment and the existing session's ID on one command line, and the CLI rejects it.

He has hit a rule about two Claude Code flags. `--environment` (v2.1.224 or later) creates a new session on a self-hosted environment, in public beta on Team and Enterprise plans. Alongside it, `--cloud` behaves as follows:

* With a session ID or URL, it is rejected.
* With a description, it is rejected in non-interactive runs.
* Bare, with no value, it is treated as absent.

From a terminal, the task can be passed as the `--cloud` description instead of a positional prompt:

```bash
claude --environment <environment-id> --cloud "<task description>"
```

For his follow-up, Tomás drops `--environment` and runs `claude -p "<message>" --cloud <session_id> --output-format json`.